**data-consolidate: MES-only production work orders**

The data-consolidate skill in Claude for Manufacturing reads the `### ERP scope` in a plant's profile, which may say that production work orders are **MES only**, meaning they exist in the manufacturing execution system and not in the ERP. In that case the skill takes work order identity from the MES export and says so once. It never reports every MES row as unmatched against an ERP that holds no work orders.